An advisor working from a hotel has one photographed statement and the prospect's word that the rest will come tomorrow. He recalls roughly what the other accounts hold and asks whether work can start from what was promised.

On the upload path of the prospect-intake skill in Anthropic's Claude for Financial Advisors plugin, the advisor can provide PDF, CSV or screenshot files, or paste text into the chat. The skill tells Claude not to proceed on a promise of files to come and to wait for them to actually arrive. It also says never to invent holdings to fill a gap while waiting. These files are the basis for the consolidated view, the prospect summary and the detailed handoff from which the firm's analysts build the full investment proposal.